Marguerite administers Claude Code for three teams: one on Amazon Bedrock, one on Claude Platform on AWS, and one on the Anthropic API. An engineer asks whether every team can have a stronger model check Claude's work partway through a task.

That capability is Claude Code's advisor tool, which is deprecated, and it depends on the provider. It requires the Anthropic API, Claude Platform on AWS, or Claude Models on Google Cloud (Anthropic managed). On the last two, Claude Code must be v2.1.300 or later. It isn't available on Amazon Bedrock, Google Cloud's Agent Platform, or Microsoft Foundry.

Marguerite's answer therefore differs by team. The Anthropic API team can use it, the Claude Platform on AWS team needs v2.1.300 or later, and the Bedrock team can't use it. The advisor turns off in January 2027.